The interview-prep skill is part of the human-resources plugin in Anthropic's GitHub repository anthropics/knowledge-work-plugins. It creates structured interview plans that contain competency-based questions and scorecards. The skill's stated aim is to evaluate candidates consistently and fairly. Within the plugin, a skill is domain knowledge that Claude uses automatically when it is relevant.